An internal admin page at a travel agency lets staff retitle the containers where booking agents keep their memories. Kenji, who wrote the page, noticed that colleagues sometimes submit a blank title or paste a whole paragraph copied from an email. He wants to validate the field before anything reaches Claude Managed Agents on Amazon Bedrock.

The rules come from the `name` body parameter of the beta Update a Memory Store endpoint, `POST /anthropic/v1/memory_stores/{memory_store_id}`. The parameter is optional and accepts a string or null. A new name must be 1 to 255 characters long and must contain no control characters. Kenji's form therefore rejects empty titles, titles over 255 characters and any control character, then sends:

```json
{"name": "Booking Preferences"}
```

Sessions created after the rename use the new name for the store's directory under `/mnt/memory/`.